**Settings a Claude Tag code channel takes from its parent**

In Claude Tag, a code channel can receive values from its parent, the Slack channel it was started from. Only `instructions` and `environment_id` can arrive this way; a parent channel supplies no other setting. When a value has that origin, the beta Claude API reports the parent's `slch_`-prefixed identifier in `slack_channel_id` and marks the entry in `sources` with `type: "slack_parent_channel"`, the `BetaClaudeTagSlackParentChannelSettingSource` object.